**I've built plenty of OAuth flows. For Anthropic's enrollment link, I'll pass a return URL and handle the callback, yes?**

This flow doesn't work like OAuth. An enrollment link sends your end customer to Anthropic's Verification Portal, where they link their user profile (the ID you send on their requests) to their own Anthropic organization. Afterward the portal doesn't send them back to your product, Anthropic doesn't tell you the profile was linked, and the user profile has no field that says it is linked. Put a line in your own interface asking the customer to return when they have finished. To see which programs apply to the profile, retrieve it and read `programs`, which reports program status rather than link status.